**Nobody on my small team has time to maintain a config of backup Claude models. Can refusals be rerouted without one?**

Yes. Send the string `"default"` as the value of `fallbacks`, and server-side fallback on the Claude Messages API makes the choice. Each refusal from a safety classifier has a category, and the API retries on the model that Anthropic recommends for that category. There is no list for your team to keep current.

One limit comes with it: where a category has no recommended model, no retry takes place and the refusal is what your app receives. The feature is in beta, so `fallbacks="default"` must travel with the `server-side-fallback-2026-07-01` beta on each request. Read `model` in the response to learn which model produced the answer.